Four details describe a newly added regulatory feed: its name, its URL, its format and what it covers. They belong under "Feed configuration → Direct regulator feeds" in the user's regulatory-legal CLAUDE.md. A regulator with no feed is filed under "Sources without feeds", and the user decides whether to follow it manually, by email or through change detection. These are the last two steps for adding a source in the catalog for reg-feed-watcher, a skill in the regulatory-legal plugin of Anthropic's claude-for-legal repository.